**Reviewing a virtual data room with a managed agent**

New uploads and batch review in a virtual data room on Box, Datasite, Intralinks or iManage are covered by one of Anthropic's legal agent templates. Four worker subagents share the job: doc-reader, extractor, normalizer and grid-writer. The folder and schema arrive in a steering event, the message that directs the session:

```
Review folder <path> against schema <schema-id>
```

This Claude Managed Agent template, tied to the corporate-legal plugin in anthropics/claude-for-legal, is `diligence-grid`.